# Test plan: a client that serves tools to workflow run threads

These cases check a Python SDK client for Claude Managed Agents (beta header `managed-agents-2026-04-01`). The agent starts workflow runs, which are background programs whose agents work in server-created session threads and can call the client's custom tools.

**Case 1: a call arrives during a busy run.** The event appears on the primary stream, and its `session_thread_id` identifies the calling thread. Pass if the client replies at once, using the event's `id` as `custom_tool_use_id` (or as `tool_use_id` for a confirmation). Fail if it waits for `session.status_idle`, because other threads can hold the session in `running`.

**Case 2: three calls finish together.** Pass if three separate requests go out. The server turns down an entire request when it refuses any one event inside it, so a batch puts valid results at risk.

**Case 3: the user interrupts with calls pending.** Run threads might still be waiting after `user.interrupt`, and each call must get an answer. Pass if calls that ask for confirmation are canceled by denial, and allowed custom tool calls are canceled with an error result that explains why:

```python
client.beta.sessions.events.send(
    session_id,
    events=[
        {
            "type": "user.custom_tool_result",
            "custom_tool_use_id": event.id,
            "is_error": True,
            "content": [{"type": "text", "text": "Canceled: the user interrupted."}],
        },
    ],
)
```

**Case 4: a result is sent after the server archived the thread.** Such a result changes nothing and can raise `anthropic.BadRequestError` (400). Pass if the client looks the thread up in the thread list and discards the result when the status is `terminated`.

**Case 5: a confirmation is late.** The response is 200. Pass if the client doesn't record that as proof that the tool ran.